Instrumentation is the mechanism by which Access Transparency captures human views on Claude Platform. Anthropic has internal tooling that can reach an organization's covered content, meaning in-scope prompts and responses sent through the Claude Messages API or Claude Code sessions. That tooling is instrumented so that each view emits an event. An organization with the feature enabled then finds the view as an `anthropic_access` activity in its Compliance API Activity Feed.